**The disclaimer header of the audit justification document**

The disclaimer header is a required block at the very top of the audit justification document that the Prior Authorization Review skill (anthropics/healthcare) writes to `outputs/audit_justification.md`. Its text is:

```
⚠️ AI-ASSISTED DRAFT - REVIEW REQUIRED
Coverage policies reflect Medicare LCDs/NCDs only. If this review is for a
commercial or Medicare Advantage plan, payer-specific policies were not applied.
All decisions require human clinical review before finalization.
```

LCDs and NCDs are the Medicare coverage policies the skill searches through the CMS Coverage MCP Connector.